Calling Claude on Amazon Bedrock from TypeScript starts with knowing the endpoint. An application that uses the `InvokeModel` API on `bedrock-runtime` needs the `AnthropicBedrock` client. One that targets `bedrock-mantle` needs the `AnthropicBedrockMantle` client instead. No second package is required to get the other client, because Anthropic distributes the pair together in its Bedrock package for the TypeScript SDK, named `@anthropic-ai/bedrock-sdk`:

```bash
npm install @anthropic-ai/bedrock-sdk
```